**How to get started with Claude for Manufacturing**

Claude for Manufacturing is a Claude plugin that drafts manufacturing documents from a company's existing systems. These steps follow Anthropic's announcement in the Claude changelog.

**1. Check the plan.** Anthropic announced the plugin as available to install on Claude's Team and Enterprise plans. Confirm that your account is on one of those two.

**2. Install the plugin.** It is named Claude for Manufacturing, and installing it is the first action in Anthropic's starting instructions.

**3. Give the opening instruction.** Once the plugin is installed, tell Claude, “Set us up.” Installing the plugin and sending those three words are the two starting actions that Anthropic lists.

**4. Plan for systems that have no connector.** A connector links the plugin to one of your business systems, and your company may run software that none of the plugin's connectors covers. Anthropic's guidance for that case is to save regular exports from the system to Microsoft 365. Claude then works from those files. The guidance calls for regular exports, so treat this as a repeating task for each unconnected system.